A climbing gym's route-description tool fills in its sign-in request from a template. After a refactor, one placeholder gets the wrong variable and the request comes back with status 400.

The endpoint is `POST /v1/oauth/token`, the Workload Identity Federation exchange of an identity provider's JWT for an Anthropic token. Malformed input returns `400 invalid_request_error` in the standard API error shape. Three things trigger it: a badly formed `federation_rule_id`, a missing required field, or a `workspace_id` that is neither a well-formed `wrkspc_...` ID nor the literal `default`. For `workspace_id`, the message names the expected format.

The first four fields here are required:

```json
{
  "grant_type": "urn:ietf:params:oauth:grant-type:jwt-bearer",
  "assertion": "<JWT>",
  "federation_rule_id": "fdrl_...",
  "organization_id": "<organization UUID>",
  "workspace_id": "wrkspc_..."
}
```

The developer checks the `fdrl_` ID and each field. Although `default` works for the Default Workspace, it is deprecated in favor of that workspace's `wrkspc_...` ID.